Months ago, Danielle set an environment variable so her coding tool would keep using its older way of connecting to MCP servers, the external tool servers Claude Code talks to. She noticed the variable in her shell profile and wondered whether it still did anything.

It still has an effect, but a different one. As of Claude Code 2.1.323, the v1 MCP client is removed. Her setting looks like this:

```
MCP_SDK_GENERATION=v1
```

With the old client gone, this value was changed to run the v2 MCP client in a compatibility mode. That mode uses an earlier handshake and relaxes the OAuth sign-in checks. So Danielle is not running the v1 client anymore; she is running v2 with those two compatibility behaviors switched on.